The Product Management plugin for Claude Cowork is a set of skills for product work. Its skills cover four jobs: writing specs, synthesizing research, running competitive analysis and keeping the roadmap honest. Among the spec-writing skills is `/write-spec`, which interviews the product manager on a problem statement and drafts a structured product requirements document (PRD). Where an admin manages plugins, the plugin may not be available yet.